Kofi is writing a small command-line tool for the admins at his Claude Enterprise company. His first draft lets people type a friendly label such as `engineering-tools` and drops it straight into the URL to fetch that plugin marketplace.

The Claude API's Get Plugin Marketplace endpoint, in the Plugins API, looks a marketplace up by ID rather than by that label. Its path parameter, `marketplace_id`, is a string holding the plugin marketplace's ID, and such IDs begin with the prefix `marketplace_`. An example is `marketplace_01HxQ3v9KpZ2mTn8RwLc4Ys7`, which gives this request line:

```
GET /v1/organizations/plugin_marketplaces/marketplace_01HxQ3v9KpZ2mTn8RwLc4Ys7
```

Kofi should have the tool ask for the ID, and he can check for the `marketplace_` prefix before sending. In the documented example response, `engineering-tools` appears as the `name` field, separate from `id`.